**My code never changes the model ID, but we use a router and fallbacks. Do I need to handle Claude's thinking blocks differently?**

The model can change without your code doing it. A router, a fallback after a refusal, or a server-side fallback can switch Claude models for you, and another provider's model can take a turn as well. In each case, keep sending the whole conversation.

Preserved thinking, which determines whether models such as Claude Sonnet 5.6 can use thinking blocks from earlier turns, treats unusable blocks gently: when the new Claude model can't use one, the Claude API drops it for that request without an error. One special case needs attention. A turn that holds a `fallback` block has its own rule for which blocks to leave out when you send it back.